**I figured the demos in Anthropic's Claude Code webinar for financial services are toy examples with no numbers behind them. True?**

That doesn't match how Anthropic describes them. The company says the live demonstrations in its on-demand webinar "Claude Code in Financial Services: From Analyzing Data to Modernizing Legacy Systems" are real examples of Claude Code tackling complex financial datasets and system architectures. Anthropic also says they come with quantified improvements in two areas, migration speed and code efficiency. The applications shown include analyzing massive trading datasets, creating forecasts, and migrating legacy COBOL systems to the cloud.